**Acting as a brand-new user after launch**

A fresh-user run needs three clean starting conditions: the Claude account (Free, Pro, Max, or Ultra plan) lacks your connector, your product holds no account for it, and the browser has no login to your product. Restore them between runs by removing the connector from Claude, deleting the account that the test created, and logging out. Each run adds the connector from your listing, clicks **Continue with Claude** in Claude's dialog box, and should show the same pages that the connector's test page showed. This is the listing test for sign-up from your connector, a beta feature, done after Anthropic turns the dialog box on.